Kwame works a help desk, and a user has sent two questions about Claude remembering things: where is the remembered information kept, and why does no overnight summary ever get produced in Chat? The organization runs Claude Desktop on third-party (3P), the deployment mode in which all model inference goes through a provider the organization configures.

The feature in question is Memory, which 3P includes. In this mode Memory is stored on the user's device and not on Anthropic infrastructure, so the answer to the first question is the user's own computer. The second is a known limit and not a fault: nightly summary generation is not available in Chat on 3P. Kwame can close the ticket without reinstalling anything.